Daily ticket sales at a city aquarium looked strange last week, and the operations coordinator wants to know which days were out of line and whether something has changed for good. This is time series anomaly detection, and the statistical-analysis skill in Anthropic's Data Analyst plugin gives Claude four steps for it. First, compute an expected value for each day, using a moving average or the same period last year. Second, compute how far the actual value deviates from the expected one; these deviations are the residuals. Third, flag deviations beyond a threshold, typically 2-3 standard deviations of the residuals. Fourth, distinguish a point anomaly, which is a single unusual value, from a change point, which is a sustained shift. One odd Tuesday at the aquarium would be a point anomaly, while sales that dropped and stayed low would mark a change point.